**Collecting the questions but not the long answers**

Hannah runs developer training and wants to learn what her colleagues ask Claude Code, so she can plan workshops around common topics. The lengthy replies would only swell her log storage.

Claude Code's OpenTelemetry export leaves out user prompt content by default, and `OTEL_LOG_USER_PROMPTS=1` enables it. A second variable, `OTEL_LOG_ASSISTANT_RESPONSES`, controls the response text on `assistant_response` events: `1` logs it and `0` keeps it redacted. When that second variable is unset, it falls back to the value of `OTEL_LOG_USER_PROMPTS`. Turning on prompts alone would therefore log the responses too. Hannah has to set it to `0` explicitly:

```bash
export CLAUDE_CODE_ENABLE_TELEMETRY=1
export OTEL_LOGS_EXPORTER=otlp
export OTEL_LOG_USER_PROMPTS=1
export OTEL_LOG_ASSISTANT_RESPONSES=0
```